A game studio shows a month-to-date Claude spending graph on an office screen. The line always sags at the right edge, and managers keep asking whether people stopped working after lunch.

The graph draws on the cost and usage endpoints of the Claude Enterprise Analytics API, and the request sends `starting_at` with no `ending_at`. When `ending_at` is omitted, it defaults to whichever is earlier: the current time, or 31 days after `starting_at`. For a month in progress, the range reaches up to now.

Each cost and usage response carries a `data_refreshed_at` timestamp. The default range can extend beyond that moment, and data later than it is incomplete, which would explain the sag. The developer can cut the line at `data_refreshed_at` or shade what follows it. Data from before the timestamp might be incomplete too, so the screen should mark recent figures as provisional.